The Python method `client.beta.sessions.create` pins a Claude Managed Agents (beta) session to US inference when its `model` override holds `"inference_geo": "us"`. The model `id` must be written again, here `claude-opus-5-6`, since the override replaces the agent's entire `model` object. The response echoes the pin at `session.agent.model.inference_geo`.

```python
session = client.beta.sessions.create(
    agent={
        "type": "agent_with_overrides",
        "id": agent.id,
        "model": {"id": "claude-opus-5-6", "inference_geo": "us"},
    },
    environment_id=environment.id,
)
print(session.agent.model.inference_geo)
```